**No default values: an anti-pattern in plugin hooks**

"No Default Values" is an anti-pattern listed in the plugin-dev plugin-settings reference for Claude Code plugin hook scripts. It describes a script that uses a settings field without a fallback. If the field is missing from the file, the variable is empty, and according to the reference a numeric test such as `[[ $MAX -gt 100 ]]` fails. The fix is to supply a default with parameter expansion before the value is used:

```bash
MAX=${MAX:-10}
```